**Code review: client-side refusal fallbacks in a PHP chat service**

The change under review adds refusal fallbacks to a service that uses the Anthropic PHP SDK on a provider without server-side fallback support. A fallback here means that a refused request is retried on a second model. The author submitted these lines:

```php
use Anthropic\Messages\RefusalFallbackMiddleware;
use Anthropic\Messages\BetaFallbackState;

// created once at startup, shared by all conversations
$state = new BetaFallbackState();
```

**Comment 1: imports.** Both classes are in the `Anthropic\Lib\Middleware` namespace. The two `use` lines need correcting.

**Comment 2: state scope.** `BetaFallbackState` should be created once for each conversation. Move the construction from startup into the code that begins a conversation, and pass the object as `requestOptions: ['fallbackState' => $state]`.

**Comment 3: the middleware is never installed.** The client has to receive a `RefusalFallbackMiddleware` under the `'middleware'` key of its `requestOptions`. The fallback entry should carry this provider's own ID for the model, so check whether `claude-opus-4-8` is spelled differently there.

Suggested revision:

```php
use Anthropic\Lib\Middleware\RefusalFallbackMiddleware;
use Anthropic\Lib\Middleware\BetaFallbackState;

// give this array to the client as requestOptions:
$clientOptions = [
    'middleware' => [new RefusalFallbackMiddleware([['model' => 'claude-opus-4-8']])],
];

// for each conversation, pass this array as requestOptions:
$state = new BetaFallbackState();
$conversationOptions = ['fallbackState' => $state];
```

**Comment 4: call sites.** The middleware retries `->beta->messages` calls, so confirm that the chat requests are sent through that path.